In its input-gathering step, the synthesize-research skill from Anthropic's product-management plugin instructs Claude to put four questions to the user. What type of research is it: interviews, surveys, usability tests, analytics, support tickets or sales call notes? How many sources or participants are there? Is a specific question or hypothesis being investigated? What decisions will the research inform?